A support engineer is reading an access change for a colleague who says Claude Code lost several repositories. The record shows that GitHub access changed, yet both lists of repository names are blank, and he is about to file a bug.

The blank lists are expected here. The record is a `ccr_agent_proxy_profile_updated` activity from the Compliance API feed (`GET /v1/compliance/activities`), describing an edit to a Claude Code agent proxy profile, a named bundle of access policy. In a `github_access_changes` entry, `repos_added` and `repos_removed` are empty when the change involves "all" access, because "all" grants every repository regardless of any explicit list.

```json
{
  "previous_access_mode": "all",
  "access_mode": "list",
  "repos_added": [],
  "repos_removed": []
}
```

"all" is a legacy mode that can no longer be assigned. He reads `previous_access_mode`, `access_mode` and `repo_count` to understand this change.